**Q: Does an MCP SEP get merged as soon as it's accepted? And can anything change after that?**

Acceptance alone does not merge it. A Model Context Protocol (MCP) Specification Enhancement Proposal (SEP) with status `accepted` still awaits its artifacts: the specification text, the reference implementation and, for a Standards Track SEP with observable protocol behavior, the conformance test. The sponsor, who acts for the sponsoring group, verifies these and sets `final`, and the pull request is merged after that. A `final` SEP can still change status, becoming `superseded` when a newer SEP replaces it. Earlier in the workflow there is another exit: a SEP in `draft` can be `withdrawn` by its author, with the author or sponsor setting that status.